What prompt caching does on the Claude API is reprice input. In an agentic task, the system prompt, tool definitions and prior turns are still resent on every turn whether caching is active or not. The difference appears on the bill: any part of that input already in the cache is charged at the model's cache-read rate. That rate is a small fraction of the base input price, and its exact value differs from model to model.